**Control-band monitoring for process metrics**

The control-band harness in the AI-native SDLC playbook watches a metric against a range around its normal level and invokes Claude on a breach. It works for process metrics as well as production ones. PR cycle time is the playbook's example: when it trips a drift rule, a rule that catches slow movement which may never cross three standard deviations (3σ), the agent writes a report for engineering leadership.